**`ModelListPage` and `ModelListParams` from `com.anthropic.models.beta.models`**

`ModelListPage` and `ModelListParams` in the package `com.anthropic.models.beta.models` are the result and input classes of a beta model listing in the Claude Java SDK for API version `2026-10-21`. They go with `client.beta().models()`, and the params builder has `addBeta`. The params builders in `com.anthropic.models.models` no longer have `betas` or `addBeta`.

```java
import com.anthropic.models.beta.models.ModelListPage;
import com.anthropic.models.beta.models.ModelListParams;

ModelListPage page = client.beta().models().list(ModelListParams.builder()
    .addBeta(beta)
    .build());
```